**Q: I tried to install an extension in Claude Desktop and got "This extension isn't signed. Ask your administrator to allow it or install a signed version." Oddly, my older unsigned ones still work. Why?**

That message appears on computers where the device key `isDesktopExtensionSignatureRequired` is set to `true`. A device key is a setting that IT installs on the computer with a device management tool, and it applies whichever account signs in. This one prevents members from installing unsigned desktop extensions. It doesn't affect unsigned extensions that are already installed, which explains why your older ones keep working. As the message says, your options are to get a signed version of the extension or to ask your administrator.